In the Claude Managed Agents version of async tools, the server takes on the job of telling the model that a tool call is still running, and a call receives at most one result. The Messages API has a feature with the same name that works differently. There, the developer's own code reports the call as still running and delivers the result later. Treat the two as separate features on Claude Platform.